**Troubleshooting: Claude is launched, but adoption seems slow**

**Symptom.** An organization has announced Claude to its staff, and the admin has the impression that some departments have not taken it up.

**Check 1: Has anyone looked at usage?** Claude provides usage analytics for Team and Enterprise plans. The Help Center article "Usage analytics for Team and Enterprise plans," one of Claude Academy's admin references, documents the feature. An admin on either of those plans can start there instead of relying on impressions.

**Check 2: Does each department have champions?** Champions are people recruited from a department who model real workflows with Claude. Claude Academy recommends recruiting them in each department so that adoption is driven from inside the team. Compare the list of champions with the list of departments. If marketing has champions and operations has none, recruit in operations and ask the new champions to show Claude at work on real operations workflows.

**Check 3: Did the launch announcement include the course catalog?** Anthropic's courses are self-paced, which lets team members take them on their own time. Claude Academy's advice is to send the catalog together with the launch announcement so that every person has somewhere to continue learning. Reread the announcement that went out. If the catalog was missing, staff did not get that pointer at launch, so share the catalog with them now and add it to any later launch announcement.

**Plan condition.** The usage analytics article in Check 1 is written for Team and Enterprise plans.